**Q: Token budget for a task in the Python Agent SDK: is `max_budget_usd` the only option? I want tokens, not dollars.**

No, use `task_budget` for tokens. This `ClaudeAgentOptions` field sets an API-side token budget and takes the form `{"total": <int>}`.

```python
from claude_agent_sdk import ClaudeAgentOptions

options = ClaudeAgentOptions(task_budget={"total": 50000})
```

The budget is sent to the API as `output_config.task_budget`, together with the `task-budgets-2026-03-13` beta header. Its type is `TaskBudget | None`, with a default of `None`. By contrast, `max_budget_usd` stops the query when a client-side cost estimate reaches a USD value, and the estimate can pass that value.